`name` and `description` are the two required fields in the YAML frontmatter of `SKILL.md`, the main file of an Agent Skill for Claude. Each has its own validation rules. The `name` is limited to 64 characters of lowercase letters, numbers and hyphens, with no XML tags and no reserved words. The `description` must be non-empty, can hold up to 1,024 characters and can't include XML tags. These two fields are the metadata that is loaded into the system prompt at startup.